**Q: `strict: true` on `browser_toolset_20260801`: harmless no-op, or error?**

It's an error. The Claude API rejects a request that sets `strict: true` on the browser use toolset entry, `browser_toolset_20260801`, and it does the same for the computer use toolset entry, `computer_toolset_20260801`. Neither entry accepts strict mode, so the flag isn't silently ignored. Strict tool use is the feature that makes Claude's tool inputs follow the JSON Schema in a tool's `input_schema`, and you normally enable it by placing `"strict": true` next to `name`, `description` and `input_schema` in a tool definition. For these two toolset entries, remove the `strict` property before sending the request.